**Reading two results from one resumed `claude -p` run**

A process that parses Claude Code's output may see a `tool_deferred_unavailable` result whose `result` field is empty, followed by another result containing Claude's answer. That sequence shows that a deferred tool call, paused earlier by a `PreToolUse` hook, was discarded because its tool was unavailable. The exit code is 0, except when the answer itself is an error. Leaving out the prompt discards the call too, with exit code 1. Both outcomes come from resuming with `CLAUDE_CODE_DROP_UNAVAILABLE_DEFERRED_TOOL` set to `1`.